**`jti`, `exp` and `aud`: three claims to confirm**

`jti` has to be new on each workload authorization grant, which is the JWT a self-hosted Claude Managed Agents deployment signs and exchanges for an access token. `exp` must not have passed when the grant arrives. `aud` must hold the issuer URL of the authorization server that receives it. The authorization server confirms all three on every request and rejects a grant that misses any one of them.